**Questions and answers: reading data from Jira Cloud**

The answers follow the endpoint reference in the Jira plugin's `jira-api` skill, in the GitHub repository anthropics/claude-tag-plugins.

**Which path prefix applies?** Platform API calls begin with `/rest/api/3/` and Agile API calls with `/rest/agile/1.0/`. The official documentation is at `https://developer.atlassian.com/cloud/jira/platform/rest/v3/` for the first and `https://developer.atlassian.com/cloud/jira/software/rest/` for the second.

**Why does `/rest/api/3/search` return `410 Gone`?** It was removed, along with `/rest/api/3/search/id`, under CHANGE-2046. Its replacement, `GET/POST /rest/api/3/search/jql`, is the enhanced search for JQL queries and the only supported one.

**How many issues match a query?** Enhanced search reports no total. Posting `{"jql"}` to `/rest/api/3/search/approximate-count` returns a fast, approximate `{"count"}`.

**Can a query be checked first?** `POST /rest/api/3/jql/parse` validates the strings in `{"queries":["..."]}` and shows their parsed structure. JQL fields, functions and reserved words come from `GET /rest/api/3/jql/autocompletedata`, and its `/suggestions` subpath proposes field values given `fieldName` and `fieldValue`.

**What controls the data in search results?** The `fields` value does, as an explicit list, `"*navigable"`, or the slow `"*all"`. Extras requested through `expand` can include `changelog`, `renderedFields`, `names`, `schema`, `transitions` and `editmeta`.

**How is a single issue read?** `GET /rest/api/3/issue/{keyOrId}` takes `fields`, `expand` and `properties`. Its history is available through `expand=changelog` or, paged, from `GET /rest/api/3/issue/{keyOrId}/changelog`.

**Where is attached JSON kept?** Arbitrary JSON on an issue is stored as entity properties, listed at `/rest/api/3/issue/{keyOrId}/properties` and handled singly by GET, PUT or DELETE at `/properties/{key}`.